Structured feedback on a design's usability, hierarchy and consistency, whether the work is a first exploration or a near-finished screen getting its final polish, is the job of one skill in Anthropic's Design plugin. That skill is called design-critique. To read it, open the GitHub repository anthropics/knowledge-work-plugins and find the file at `design/skills/design-critique/SKILL.md`.